Who creates the certificate authority (CA) for an MCP tunnel in Claude Enterprise? With a setup token, the setup component of the tunnel stack does it. When you do that job instead, and perhaps also issue the server certificate that the stack's proxy uses, you are following the approach called "your own certificates." The CA is always yours under this approach, while supplying the proxy's server certificate is optional.